**I understand the mechanics of prompt caching on the Claude API, but how should I decide where the breakpoints go in a real app?**

Begin by identifying which parts of your requests stay consistent across multiple calls. Then place your cache breakpoints, the `cache_control` fields that mark where cached content ends, to maximize reuse while minimizing cache invalidation.

Both goals matter because the cache is used only when everything up to and including a breakpoint is identical. A breakpoint placed too early leaves stable content uncached, and one placed after changing content gets invalidated. Tool definitions and system prompts rarely change, so they are strong candidates. Claude processes tools, then the system prompt, then messages, and you have up to four breakpoints per request to distribute across them.